A coworker tells Olu, a project manager at an engineering firm, to click his initials in the lower left corner of claude.ai and set up a page with his own handle. Olu clicks, and the menu has no such entry.

The missing item is "Create Claude profile," which starts the setup of a Claude profile and username (a unique public @name). When that option is absent, or when Claude says the account can't choose a username right now, the person's plan or an organization they belong to may not support usernames. Olu has two things to check: his plan, because profiles and usernames are in beta on Ultra plans, and any organization he is a member of. If Claude asks him to switch to his personal account, he should switch and try again. Profiles also aren't available in Claude Mobile.